**Q: Our MCP tunnel won't connect. Do I need to open an inbound port? I'm also seeing something about a receive buffer.**

Inbound ports aren't required, because MCP Tunnels (private beta) uses cloudflared, Cloudflare's tunnel agent, which makes outbound-only connections. Look in the cloudflared logs for errors. The common causes are an invalid tunnel token and a firewall blocking outbound port 7844, TCP and UDP, to Cloudflare's edge. Verify outbound connectivity to the ranges 198.41.192.0/19 and 2606:4700:a0::/44.

As for the buffer, cloudflared may log "failed to sufficiently increase receive buffer size". That is a QUIC transport tuning issue, and the quic-go UDP buffer documentation explains how to adjust it.